# Worked example: a team with little DPA history sets up privacy-legal

Suppose a privacy lawyer runs `/privacy-legal:cold-start-interview`, the setup skill of the privacy-legal plugin in Anthropic's claude-for-legal repository. The team has negotiated few data processing agreements (DPAs), has no DPA template to share, and is unsure whether the company is a controller or a processor. Here is what the skill instructs Claude to do at each point.

**The lawyer wants to skip the role question.** The skill forbids letting it pass. Claude is to walk through it by asking whose privacy policy governs a customer's user data once it comes into the company's system, the company's or the customer's.

**The playbook has little experience behind it.** The DPA playbook is the part of the practice profile (the config CLAUDE.md) that lists the team's negotiating positions. Claude is not to fill it from generic positions, and adds this note to the file:

```
[POSITIONS UNTESTED — this team hasn't negotiated many DPAs yet. Treat as starting points, not settled positions.]
```

**The template is missing.** After writing the profile, Claude is to flag the gap: "You're running without a standard DPA — first time a customer asks, you'll be negotiating from scratch. Want to draft one?" A missing reference privacy impact assessment (PIA) would be noted as a gap too.

**No research tool is connected yet.** Claude is to recommend connecting one ahead of the first DPA review or PIA. Until that happens the plugin marks every citation unverified, and afterward it checks citations against a current database. If the lawyer works in Cowork, the connection is made under Settings → Connectors; in Claude Code, it is authorized when a skill prompts for it.